Ten hours of a lawyer's time per agreement, cut to about one: that is the reduction Anthropic's customer case study attributes to contract agents powered by Claude. Before large language models, lawyers read every line by hand, and at a top firm where a partner bills $1,000 an hour, those 10 hours made a $10,000 document. The agents belong to Spellbook, and the phrase "a true 10x efficiency improvement" is how its CEO and co-founder, Scott Stevenson, described the result.